**We're a company outside the United States and want our Claude billing address to be our real office, not the address on our payment card. What paperwork does Anthropic want?**

Send a VAT registration certificate that matches the location you are requesting. That is the document Anthropic's Support team asks non-US Claude customers to provide when they want a billing address that differs from the payment method address. Its purpose is to verify your primary business location, so check that the location on the certificate is the same one you name in the request. Once Support has verified it, the billing address won't update automatically when you later change payment methods. US customers use other documents: state of incorporation, business license, or tax ID documentation.